Aiko is writing a help desk agent in TypeScript. Her triage rules live in a file, each run adds a line about one ticket, and she wants the rules cached separately from that line.

With the TypeScript Claude Agent SDK, she imports the `SYSTEM_PROMPT_DYNAMIC_BOUNDARY` marker and gives it its own element in the `systemPrompt` array:

```typescript
import { readFile } from "node:fs/promises";
import { query, SYSTEM_PROMPT_DYNAMIC_BOUNDARY } from "@anthropic-ai/claude-agent-sdk";

const instructions = await readFile("triage-instructions.md", "utf8");
const ticketContext = "Customer plan: Enterprise. Other open tickets from this customer: 3.";

for await (const message of query({
  prompt: "Triage ticket 4821",
  options: {
    systemPrompt: [instructions, SYSTEM_PROMPT_DYNAMIC_BOUNDARY, ticketContext]
  }
})) {
  // ...
}
```

Strings ahead of the marker go out as one text block and strings after it as a second, and each block has its own cache breakpoint. The Python SDK doesn't offer this form. On platforms other than the Claude API and Claude Platform on AWS, or with pre-release capabilities off, it takes Claude Code v2.1.334 or later.